**How a buyer tells which supplier emails are held**

Four conditions can hold a supplier email: a missing address, a missing response date, a revision that has not been verified, or an approval still undecided. In Claude for Manufacturing, a draft held for one of these reasons shows `HELD` where the delimiter `=== SUPPLIER EMAIL — SENDABLE — <supplier> ===` would otherwise say `SENDABLE`. The RFQ (request for quote) package never switches to HELD, since that label is reserved for emails. This labelling comes from Step 9 of the supplier-quote-request skill, which produces one outbound-checked draft per supplier, each addressed to a single recipient.